**Model, system, tools or history?**

After a deployment, an agent built on the Claude API stops reading from its prompt cache, and the team suspects either a reworded system prompt or a reordered tool list. A model change or rewritten message history could also be responsible. Where the platform provides cache diagnostics and the agent has opted in by sending a `diagnostics` object with every request, the server compares consecutive requests and identifies which of those four areas differed. On turns after the first, the answer is in `diagnostics.cache_miss_reason.type`.